**Q: Minimum inputs for the `anthropic_service_account` data source?**

Just one. In the Anthropic Terraform provider, this data source requires `service_account_id`, a String holding the ID of the service account, which is a named non-human identity in your organization.

```hcl
variable "service_account_id" {
  type = string
}

data "anthropic_service_account" "example" {
  service_account_id = var.service_account_id
}
```

The schema lists no optional arguments. Everything else is a read-only String that you can reference but not set: `archived_at`, `archived_by_actor_id`, `created_at`, `created_by_actor_id`, `description`, `id`, `name`, `organization_role`, `updated_at` and `updated_by_actor_id`. Since `name` is among the read-only attributes, the lookup is by ID and not by name.